**Q: I'm new to building Claude Code plugins and keep seeing "MCP" everywhere. What does it actually let my plugin do?**

MCP stands for Model Context Protocol. According to the mcp-integration skill in Anthropic's plugin-dev toolkit, MCP lets a Claude Code plugin integrate with external services and APIs through structured tool access, so the capabilities of a service appear as tools within Claude Code.

The skill lists four key capabilities. A plugin can connect to external services such as databases, APIs and file systems. It can provide 10+ related tools from a single service. It can handle OAuth and complex authentication flows. Finally, MCP servers can be bundled with the plugin for automatic setup.